**Incident review: a month-end outage caused by the tier spend cap on Claude Platform on AWS**

*What happened.* On the 26th, every API call from our document service to Claude Platform on AWS began returning HTTP 429. The workers retried for an hour with no success.

*Cause.* The organization's usage for the calendar month had reached the monthly spend cap of its usage tier. The Start, Build, and Scale tiers each have such a cap. Once it is hit, retries keep failing until 00:00 UTC on the first of the following month, unless the organization moves to a higher tier before then.

*Cost.* We were billed for somewhat more than the cap. Spend is computed at list prices and may lag recent usage by about 2 hours, so traffic kept flowing past the threshold, and that excess is charged.

*Why on-call missed the notice.* A tier cap email goes to the organization's **Email recipients** and to the address used at AWS Marketplace sign-up. Neither included the on-call alias. Addressing a role, such as all admins, isn't possible on this platform, so we added the alias explicitly.

*Recovery.* An engineer signed in to the Claude Console with the Admin role, opened `platform.claude.com/spending/rate-limits`, clicked **Request higher limits**, completed all fields, stated that we needed a higher tier, and clicked **Send request**. Anthropic support answered at the contact address. Only one request per organization is accepted every 24 hours, so the first submission had to be complete. Contacting our Anthropic account representative or Anthropic support was also open to us.